Do phone visitors sign up through the site's popups at the same rate as desktop visitors? Priya, who handles marketing for a yoga studio, wants to know before she plans next month's membership offer.

According to its Claude marketplace listing, the Poptin plugin for Claude ("Email Marketing & Pop Ups - Poptin") can compare popup conversion rates by device, which answers her question directly. The listing names related abilities too: building audience segments, meaning groups of subscribers, based on subscriber activity; pausing or resuming existing popups and forms; and seeing which campaigns get the most clicks so that the results can shape the next offer.

Priya could compare her popups by device, pause one that underperforms, look at which campaigns drew the most clicks, and build a segment from subscriber activity for the new offer.